**Where the changes go when updating a Claude Tag Slack channel**

The values to change on a Slack channel set up for Claude Tag are not placed at the top level of the JSON request body. They are wrapped in one object, as in `{"settings": {}}`, which shows the shape with no changes inside. In the Claude API's beta Update Slack Channel endpoint, that wrapper is the `settings` parameter, typed as `BetaClaudeTagSettingsUpdate`.